**Q: I wrote a rubric and have a model scoring my Claude app's answers against it. The scores seem sensible. Can I freeze the rubric now?**

First have a person read some graded examples. A model that scores outputs is called an LLM grader or model judge. Such graders are convenient and usually reasonable, but they have two known weaknesses: they can be gamed, and they can fixate on surface features of an answer. Put several outputs next to the grades they received and show them to whoever relies on the eval. Lock in the rubric only after that person agrees the grades measure the right thing. For any criterion that code can verify, prefer a programmatic check.